Contact Manager for GoHighLevel reaches further than its name suggests, according to MakeBox AI's listing in the Claude marketplace. The listing says the plugin provides all MakeBox tools for GoHighLevel, not only the contact tools. It puts the total at more than 700 actions, covering conversations, calendars, deals, workflows, invoices, emails, social posts, AI agents and more.